**The five-minute window for token-based uploads from Claude**

Claude has five minutes from your MCP server's response to start each upload that uses the tool call's `Authorization` header, which is what `credentials: "include"` asks for. The files don't necessarily go in parallel, since Claude can send them in sequence. A tool that receives several files in one call should therefore give each file a URL that authorizes itself, such as one with a short-lived signature. In the experimental MCP extension `io.modelcontextprotocol/files`, that is done by setting `credentials` to `"omit"` on the upload targets, the objects that tell Claude where each file goes.